Email notices about a Claude model's retirement are sent by Anthropic to customers with active deployments of that model on the Claude API. They add to the announcement Anthropic makes on its model deprecations page before the model retires. Cloud platform customers should not rely on such an email. That applies even to platforms Anthropic operates, such as Microsoft Foundry or Claude Platform on AWS, where customers should check which retirement dates apply to them.